**Q: The Zoom plugin for Claude keeps mentioning "skill chains" in its webhook material. What are those, and how many does it list?**

A skill chain, in the Zoom plugin's webhooks subscriptions reference (`partner-built/zoom-plugin` in Anthropic's knowledge-work-plugins repository), combines Zoom webhooks with Zoom REST API calls in one workflow. The reference says the two are commonly combined this way and lists three chains:

- **REST API → Webhooks**: create a meeting and subscribe to events.
- **Webhooks → REST API**: receive an event and fetch details.
- **Users API → Webhooks**: create a user and subscribe to user events.

The arrow shows which side comes first. Two of the chains begin with an API call, and one begins with an incoming webhook event.